An actor in the Claude Code Analytics API is the user or API key that performed Claude Code actions. One actor can have several records for the requested day: there is a record for each combination of `terminal_type`, `customer_type`, `subscription_type` and `is_remote` values. To get an actor's daily totals, add up all of its records.